**Ranges up to `/8` are allowed, so `10.0.0.0/8` looks like a neat way to cover our whole internal network in Claude's IP allowlist. Any reason not to?**

It fits the size limit but is the wrong kind of address. `10.0.0.0/8` is a private range, and Anthropic compares each covered request's public IP address with your list. The allowlist (in beta) needs the public addresses from which your traffic leaves your network, so ask your network team for those. Be careful if one of them belongs to a shared proxy. An attacker who holds a leaked key or a stolen sign-in could potentially use it through that proxy, since the request would come from an address that you listed.